**Course-correcting and narrowing scope in Claude Code**

Course-correcting and narrowing scope are two ways to steer Claude Code mid-task with a follow-up prompt. A course correction states the constraint that the current approach breaks:

```text
that is not right: the function signature needs to stay backward-compatible. try a different approach
```

Narrowing scope says which edits to keep and asks for the rest to be undone:

```text
that is too much. keep only the changes to the validation logic in src/forms/ and undo your other edits
```

Both are examples to adapt with your own constraint or path.